**Telling a new session which upload to mount and at what path**

Two values describe a mounted file in Claude Managed Agents: the ID of the upload and the path where it should appear. The Anthropic Go SDK (beta) calls them `FileID` and `MountPath`, with the path wrapped in `anthropic.String`. Both sit in `anthropic.BetaManagedAgentsFileResourceParams`, which is assigned by pointer to `OfFile`. The resulting `anthropic.BetaSessionNewParamsResourceUnion` is one element of the `Resources` slice of a new session.

```go
entry := anthropic.BetaSessionNewParamsResourceUnion{
    OfFile: &anthropic.BetaManagedAgentsFileResourceParams{
        FileID:    file.ID,
        MountPath: anthropic.String("/data.csv"),
    },
}
resources := []anthropic.BetaSessionNewParamsResourceUnion{entry}
```